When a Claude support chatbot mishandles one job, such as greeting customers, a developer wants to fix the relevant wording fast. That is easier if the prompt was written piecemeal, with each task getting the parts that Claude needs to do it well. The whole must still balance two needs: direction and context for appropriate replies, and room to deal with many kinds of inquiry. The technique is breaking the complex prompt into subsections.